A developer is writing a convenience function for an API feature that is still in beta, to contribute to the Anthropic SDK for TypeScript. She has to choose its name and location, and she is inclined to give it a folder of several files. The CLAUDE.md of the anthropic-sdk-typescript repository settles each point.

Beta helpers carry the prefix `beta`, as `betaZodTool` and `betaTool` do, and they live in `src/helpers/beta/`. GA helpers, those for generally available features, stay in `src/helpers/`.

Her folder idea does not work for the import path. A `helpers/beta/<name>` subpath is a flat file, `src/helpers/beta/<name>.ts`, because the wildcard export doesn't resolve a directory. So she picks a name that starts with `beta` and backs the subpath with one `.ts` file directly inside `src/helpers/beta/`.